At a game studio, build engineer Kofi had version-control steps that had to run whenever a fresh working directory appeared, plus cleanup steps for when it went away. Once the team's Claude Code agents began running in isolated worktrees, which are separate working directories for a repository, he was running those steps by hand and sometimes forgot the cleanup.

Two hook events handle this. A hook event is a moment at which Claude Code triggers a hook that you have configured. Claude Code 2.1.50 (February 20, 2026) added `WorktreeCreate` and `WorktreeRemove`, which enable custom VCS (version control system) setup and teardown when agent worktree isolation creates or removes worktrees. Kofi attached his setup steps to `WorktreeCreate` and his cleanup steps to `WorktreeRemove`. Both events require version 2.1.50 or later.